**Domain-specific guided summarization with Claude**

Guided summarization means giving Claude an explicit framework to follow when it condenses a document. A general legal framework can be applied to any document, but it becomes more powerful when it is tailored to a known document type. The Claude Cookbook guide "Summarization with Claude" (published August 7, 2024) demonstrates this in Python with a function called `guided_sublease_summary`, whose default model is `claude-sonnet-5-5`.

Tailoring begins with the system prompt, which names both the specialty and the kind of document: "You are a legal analyst specializing in real estate law, known for highly accurate and detailed summaries of sublease agreements."

The user prompt then lists six aspects to cover:

1. Parties involved (sublessor, sublessee, original lessor)
2. Property details (address, description, permitted use)
3. Term and rent (start date, end date, monthly rent, security deposit)
4. Responsibilities (utilities, maintenance, repairs)
5. Consent and notices (landlord's consent, notice requirements)
6. Special provisions (furniture, parking, subletting restrictions)

Layout is specified as well. Claude is asked for bullet points nested within an XML header for each section, and a short sample shows the shape:

```
<parties involved>
- Sublessor: [Name]
// Add more details as needed
</parties involved>
```

A fixed list of fields raises the question of what to do when an agreement is silent on one of them. The prompt answers it with one instruction: information that is not explicitly stated in the document should be noted as "Not specified". In the guide's example, which calls the function with its default `claude-sonnet-5-5` model on a Philadelphia office sublease, the term and rent section gives a start date of April 1, 2006 and lists the security deposit as "Not specified".